Your organization's security requirements are yours to apply when you deploy a Claude Enterprise MCP tunnel to Kubernetes. The steps for deploying the Helm chart get the tunnel stack running, and the engineer's organization is responsible for adjusting the result to its own requirements. What those steps produce is called a reference deployment, a baseline that you're expected to adapt.